**Q: My Claude Code plugin ships as an npm package, and I've been counting on its install script to do some setup. That runs like in any npm install, doesn't it?**

It doesn't run anymore. Claude Code 2.1.275 (September 17, 2026) changed how plugins installed from an npm source are fetched. From that release, Claude Code retrieved the package with this command and verified its integrity:

```
npm pack --ignore-scripts
```

The result of the change was that a package's install scripts no longer run. Any setup that your plugin placed in such a script will therefore be skipped when the plugin is installed from npm. The change was described for plugins with an npm source specifically.